**We deploy Claude Enterprise MCP tunnels with Kustomize. Which removal instructions apply to us, and what defaults do the commands assume?**

Kustomize counts as `kubectl apply`. For that tool and for Argo CD, use the Helm instructions at every point where your tool has no instructions of its own. Unless a step says otherwise, the Helm commands for removing an install (one deployment of the tunnel stack) rely on `values.yaml` and the name `mcp-tunnel`. If you gave the install a different install name, substitute it for `mcp-tunnel` in each of that install's steps and commands, including those in related procedures that a step sends you to. Should you also run Docker Compose hosts, their commands are run from inside the install's deployment directory.